**Stride values for turning a Zoom I420 frame into RGB**

Four row strides describe the buffers when a Zoom Video SDK frame in YUV420 (I420) format is converted to RGB on Linux: `width` for the Y plane, `width / 2` for the U plane, `width / 2` for the V plane, and `width * 3` for the RGB destination. After those buffer and stride pairs, the call receives `width` and `height`. The function taking these arguments is `libyuv::I420ToRGB24`, and the Zoom plugin's guide `raw-data-vs-canvas.md` uses that single call as the whole libyuv implementation of `ConvertYUV420ToRGB`.

```cpp
libyuv::I420ToRGB24(
    (const uint8_t*)yBuffer, width,
    (const uint8_t*)uBuffer, width / 2,
    (const uint8_t*)vBuffer, width / 2,
    rgbBuffer, width * 3,
    width, height
);
```